After a university research office reorganized access in its Claude Enterprise organization, an analyst named Devon lost web search overnight. His colleague, whose account was untouched, still has it, and web search is on for the whole organization.

The difference is their member role. Devon was moved to the "Custom" role, while his colleague kept the built-in User role. User members inherit the capabilities the organization has enabled. "Custom" members don't inherit them automatically. Each capability a "Custom" member needs must be explicitly granted by a custom role that is assigned to one of that member's groups.

To restore his access, the administrator opens Organization settings > Roles, enables web search on the Capabilities tab of a custom role, and makes sure that role is assigned to a group Devon belongs to. The change may take up to 15 minutes, and he may need to refresh his browser.